Fatima has just saved her company's Datadog keys in Claude Tag's admin settings. She'd like to know that the setup works now, instead of finding out during the next late-night incident.

Claude itself can confirm it. In a channel where the Datadog connector is on, she starts a new thread and sends:

```text
@Claude what can you access from this channel?
```

Datadog appears in Claude's list once the connector is live.

Two conditions matter for this check. The channel has to be one where the connector is on, and the thread should be new, because new threads pick up the connector on their own. In a thread that already existed, Fatima would have to ask Claude to use Datadog by name.